The stakeholder-summary skill, in the commercial-legal plugin of Anthropic's claude-for-legal GitHub repository, lists the requests that should trigger it in its description. It is meant for use when a user says "summarize for the business", "write this up for [stakeholder]", "explain this to procurement" or "non-legal summary". It also applies when a contract review is done and needs to go to someone outside legal.